**`Anthropic::Client.new` credential arguments in Ruby**

`Anthropic::Client.new` builds the Ruby SDK's Claude API client and has four credential arguments: `api_key:`, `auth_token:`, `credentials:`, and `config:`. In the release for API version `2026-10-21`, passing two or more raises `ArgumentError`, with `nil` counting as not passed. A single one is used with no fallback to the environment or a profile on disk. Earlier versions raised only for `credentials:` with `config:`; otherwise they sent the key if present, or else the token. The platform clients keep their own rules.

```ruby
# Raises ArgumentError
Anthropic::Client.new(api_key: api_key, auth_token: auth_token)
```